**Claude for Google Workspace: what the add-on does in each app**

Claude for Google Workspace is an add-on from Anthropic, offered in beta, for using Claude in Google Docs, Google Sheets and Google Slides. It supports two ways of working. A user can bring Claude into one of those Google Workspace apps and have it draft, analyze and build in the file that is open, or the user can work on the files directly in Claude.

The add-on does different work in each of the three apps.

In documents, Claude for Google Docs writes drafts from scratch and tightens the wording and structure of existing text. Each change arrives as a suggestion, which the user either applies or dismisses.

Spreadsheet work belongs to Claude for Google Sheets. It builds financial models and analyzes data, and it can pull live numbers in from the user's data sources.

For presentations, Claude for Google Slides builds slides from the user's slides layout. It also edits whatever the user has selected and flags elements that overlap one another.

A review step is common to all three, although it looks different in each app. Docs shows suggested edits, Sheets shows highlighted cells, and Slides shows the new slides, all before the user accepts them. Any change that Claude makes can be accepted or edited by the user. Anthropic summarizes the arrangement with the sentence "You stay in control of what changes."